Botify MCP, listed as a plugin in the Claude marketplace on claude.com, is described as helping users get ready for shopping agents. Its listing gives four examples of such agents: Meta Muse, Grok Bot, ChatGPT Dots and Claude Duet. The claim appears alongside the plugin's other stated uses, such as checking which pages AI bots reach.